# Timeline: How Graphite Came to Build Its Code Reviewer on Claude

Graphite is a developer platform whose AI reviewer comments on pull requests, the proposed code changes that await review. Anthropic's customer case study on Graphite traces this sequence.

**Early 2023: first experiments.** Development teams had asked repeatedly for AI-powered code review, so Graphite explored it. The results disappointed. "The models would hallucinate and confidently claim problems in pull requests that didn't exist," said co-founder Tomas Reimers, who added that incorrect but specific statements left people frustrated.

**Model testing.** Graphite ran leading AI models against 500 pull requests, a mix of synthetic and real-world examples containing known bugs that even experienced engineers struggled to spot. Only Claude met the company's standards for code review.

**Release of Claude 3.5 Sonnet.** The case study calls this release a decisive breakthrough. Alyssa Baum, Lead AI Engineer at Graphite, described the effect on the team's evaluation: "Not only did our eval performance skyrocket, but it identified bugs in our test dataset that we hadn't even realized were bugs." A/B testing then confirmed Claude's superior performance.

**October 2024: launch.** Demand was higher than expected, and Anthropic quickly helped scale Graphite's rate limits to meet customer needs. Anthropic's team also gave guidance on evaluation frameworks and implementation strategies through a dedicated Slack channel.

**Ten years out: a forecast.** Reimers stated Graphite's belief that "10 years from now, individuals aren't going to write software." He expected LLMs (large language models) to write the majority of code, guided by or collaborating with humans who connect their product to the outside world.